A QA engineer needs to confirm that a spreadsheet generated in a Skills Cookbook notebook (anthropics/claude-cookbooks) really reaches her disk and opens properly.

The guide `skills/CLAUDE.md` gives a five-step test for file download. She first runs the notebook cell that generates the file. Next she checks the response for a `file_id`, the identifier that Skills return for a generated file. She then uses the `download_all_files()` helper, verifies that the file appears in the `outputs/` directory, and opens it in its native app to validate it.

The helper comes from `file_utils.py`, alongside a function that pulls file IDs from the response:

```python
from file_utils import extract_file_ids, download_all_files
file_ids = extract_file_ids(response)
```

Running `ls -lh outputs/` is the guide's command for checking which generated files are in that directory.